A response with `stop_reason: "refusal"` means that Claude declined the request. If you want such a request tried on another model without writing the resend yourself, the Anthropic SDK ships an interceptor for the job: the refusal-fallback middleware. Once registered, it resends declined requests to a fallback model automatically. It covers calls made through the beta Messages namespace, `client.beta.messages` in Python, and a streaming call may still hand the refusal back to your code.